Tool use on the Claude API works as a contract between an application and the model. The application's side of the agreement is to specify which operations are available and what shape their inputs and outputs take. Claude's side is to determine when to call those operations and how, based on the conversation. A developer therefore describes the tools and leaves the choice of call to the model.